A market researcher notices that one long-running agent job keeps pulling pages from a site she distrusts. She wants to block that site for this job only, without changing the shared configuration that her teammates also use.

Claude Managed Agents allows a mid-session update of a session's `agent.tools` and `agent.mcp_servers`, including permission policies and the web tools' domain lists, without creating a new agent version. The change is session-local, so her teammates' runs and the agent itself stay as they were.

Two conditions apply. The session must be `idle`, so she first sends `user.interrupt` if it is running. The update is also a full replacement rather than a merge. She must send the complete `agent.tools` list, with the site added to `blocked_domains`, and not just the entry she changed.